**`paths` in Claude Code skill frontmatter**

`paths` is an optional field in a Claude Code skill's `SKILL.md` that holds glob patterns for the files that activate the skill. It accepts a comma-separated string or a YAML list, and the patterns use the same format as path-specific rules. Write them relative to your primary working directory. Some cases use Claude's current directory instead.

```yaml
---
name: api-conventions
description: API design patterns for this codebase
paths:
  - "src/api/**/*.ts"
---
```